**What the user should see during a fix: interface states for a text editor session**

An app built on Claude's text editor tool (`text_editor_20250728` on the Claude API, for Claude 4 and later models) has to distinguish a proposed edit from a finished one. The `stop_reason` field of each response, which states why Claude stopped, gives the cue. The states below follow Anthropic's example, where `claude-opus-5-6` fixes a missing colon in `primes.py`.

*State one: edit requested.* The response has `stop_reason` `"tool_use"` and contains a `str_replace` call, a request to replace an exact string. Its input is enough to show a preview:

```json
{
  "command": "str_replace",
  "path": "primes.py",
  "old_str": "    for num in range(2, limit + 1)",
  "new_str": "    for num in range(2, limit + 1):"
}
```

Both strings begin with the line's indentation, and the added colon is the only difference. The file is unchanged at this point.

*State two: edit applied.* The application makes the replacement and sends the result back to Claude.

*State three: explanation ready.* The next response has `stop_reason` `"end_turn"` and no tool call. Here `claude-opus-5-6` opens with "I've fixed the syntax error in your primes.py file" and points to line 19 in the `get_primes` function. It shows the old and new versions of the `for` line. It then gives the cause: without the colon, Python raises a syntax error because it doesn't know where the code block begins.